**`--settings`, `CLAUDE_CODE_AUTO_CONNECT_IDE` and `CLAUDE_CODE_SHELL_PREFIX`**

`--settings` is a flag added in Claude Code 1.0.61 that loads settings from a JSON file. `CLAUDE_CODE_AUTO_CONNECT_IDE`, from the same release, disables IDE auto-connection when set to `false`. `CLAUDE_CODE_SHELL_PREFIX`, also new in 1.0.61, is for wrapping the shell commands run by Claude Code, both those from Claude and those provided by the user.

```
CLAUDE_CODE_AUTO_CONNECT_IDE=false
```